A value made of digits stays a string when the Model Context Protocol (MCP) tool's input schema declares that property `"type": "string"`: typing `zip:=10001` delivers `"10001"`. Properties declared as `number`, `integer`, `boolean`, `object` or `array` get their values JSON-parsed, and a mismatch with the declared type produces a usage error identifying the offending key. This schema-driven typing is how the experimental `mcpdo` client handles the `key:=value` and `--tool-arg` styles of `tools/call`.